The `export` command of an admin sign-in with Claude's `ant` CLI also serves as the first fix for an expired token:

```bash
export ANTHROPIC_AUTH_TOKEN=$(ant auth print-credentials \
  --profile admin --access-token)
```

The token that it places in `ANTHROPIC_AUTH_TOKEN` is short-lived, and nothing renews it in that variable. Rerun the command when requests start returning 401; it gets a new token if the old one has expired. Should the 401s continue, repeat the `ant auth login` command that you used, then run the `export` once more.